**Q: Claude Code exits with "Managed settings document could not be parsed". I tried `claude doctor` to diagnose it and got the same error. Would `claude -p` or the Agent SDK get around it? Also, could a wrong setting value be the cause?**

No on both counts. This error appears in interactive sessions, `claude -p`, Agent SDK sessions, background sessions, and most subcommands, and `claude doctor` is one of them. Switching among these won't get past it.

The error means a deployed managed settings document can't be parsed as a JSON object at all. A schema problem in a document that does parse doesn't produce it. Have the machine's administrator fix or remove the document named at the start of the error line.